**Retuning how much Claude thinks when migrating to Claude Opus 5.6**

A level chosen through testing on Claude Opus 5.5 shouldn't be assumed to yield the same amount of thinking on Claude Opus 5.6. Requests remain valid, because both models offer an identical set of five levels, yet what each level means is model-specific. Run your real workloads at several levels to pick one, starting from the value both models use by default. The setting in question is effort, and that default is `medium`.